**Q: Student here. Most of what I ask for is "fix this one function." Is Claude Opus 5 the wrong tool for small stuff like that?**

It handles that fine. Claude Opus 5 performs well on easier tasks such as single-turn edits, where you ask once and get the change back. Just don't expect a dramatic jump there, because the difference from prior models is smaller on that kind of request.

The model is built for complex agentic coding and enterprise work, and it has particular strengths in long-horizon agentic tasks, the ones that run across many steps. Its strongest coding results come on difficult jobs: features spanning multiple files, larger refactors, and end-to-end feature work. A class project of that size is where its strengths would show more clearly.